**Q: I assumed the mcp-builder evaluation harness takes its questions as JSON. Is that the format?**

It is XML, not JSON. An evaluation file for the harness in Anthropic's mcp-builder skill has an `<evaluation>` root element, and inside it sit `<qa_pair>` elements. Each pair holds one `<question>` and one `<answer>`. A file with two of the MCP Server Evaluation Guide's sample pairs looks like this:

```xml
<evaluation>
   <qa_pair>
      <question>Find the project created in Q2 2024 with the highest number of completed tasks. What is the project name?</question>
      <answer>Website Redesign</answer>
   </qa_pair>
   <qa_pair>
      <question>Search for issues labeled as "bug" that were closed in March 2024. Which user closed the most issues? Provide their username.</question>
      <answer>sarah_dev</answer>
   </qa_pair>
</evaluation>
```